Unblocked, a plugin on the Claude marketplace, says that it ranks, compresses and assembles context server-side before passing it to a coding agent, and it names the outcome of that process. In its words, the result is "reliable code that reflects how your team actually builds software, generated with fewer tokens and less back-and-forth." The statement is Unblocked's own claim about its product.